**Plugin marketplace validation from Python: possible? Do repos and archives use the same call?**

Yes, it is possible, but the Anthropic Python SDK splits it into two methods on `client.organization.plugin_marketplaces`. For an archive, call `validate_archive(**params)`, which sends POST /v1/organizations/plugin_marketplaces/validate_archive. For a repository, call `validate_repository(**params)`, which sends POST /v1/organizations/plugin_marketplaces/validate_repository.

```python
report = client.organization.plugin_marketplaces.validate_archive(**params)
report = client.organization.plugin_marketplaces.validate_repository(**params)
```

Both return the same type, `PluginMarketplaceValidationReport`, so the code that handles the result can serve either call. Neither endpoint path contains a marketplace ID, unlike `retrieve` and `update`, which take `marketplace_id` as their first argument. In the snippet, `client` is your SDK client and `params` holds the request parameters.